**Which Analysis to Ask Claude For in a Portfolio Review**

A portfolio performance review with Claude reaches its Analyze phase once holdings data has been retrieved from an enabled data integration. Claude Academy's example prompt for this phase combines portfolio-level and position-level requests, and each one serves a different question.

*How did the portfolio do overall?* Ask Claude to calculate the weighted average portfolio return, using position sizes as the weights, for every time period. Weighted returns show total portfolio performance across time horizons.

*Did the holdings outperform the market?* Ask for each holding's total return compared with a benchmark. The example, a technology portfolio holding MSFT and AAPL, uses NASDAQ-100 index returns. This comparison reveals alpha generation.

*Which positions are falling behind?* Have Claude rank the holdings by year-to-date (YTD) performance and identify any laggards.

*How well are the companies executing?* Request a determination of which positions beat or missed earnings expectations in the last quarter. Earnings surprise analysis indicates execution quality.

*Where might rebalancing be due?* Ask Claude to compare each stock's forward price-to-earnings (P/E) ratio with its 5-year average. This relative valuation check identifies potential rebalancing candidates.

A quarterly review can request all five in a single prompt, as the example does:

```
Calculate the weighted average portfolio return based on position sizes for each time period. Compare each holding's total return against the NASDAQ-100 index returns. Rank holdings by YTD performance and identify any laggards. Calculate which positions have beaten or missed earnings expectations in the last quarter. Assess relative valuation by comparing each stock's forward P/E to its 5-year average.
```